`BetaFallbackState.Create()` produces the per-conversation state object used with `BetaRefusalFallbackHandler` in the Anthropic C# SDK. That handler provides refusal fallback, meaning another model serving a declined request, on platforms other than the Claude API and Claude Models on Google Cloud (Anthropic managed). Creating the object is one step; putting it in scope is another, done by calling `Use()` in a `using` block.

```csharp
var fallbackState = BetaFallbackState.Create();
using (fallbackState.Use())
{
    // requests for this conversation
}
```